Employees at a design agency click to connect the asset library in claude.ai, and their browsers land on a page that never loads. The library sits behind a Claude Enterprise MCP tunnel, and the address bar shows a tunnel address.

The sign-in has redirected to a tunnel address that the members' browsers can't load. The fix is to give those browsers a sign-in URL that they can reach. The agency chooses how Claude finds the OAuth endpoints and uses that method to supply the URL.

If the agency uses a Tunnel OAuth configuration, which names the issuer and endpoints for Claude, it sets **Authorization endpoint** to the reachable sign-in URL.